`deployment-weekly-field-digest.yaml` is the file that puts the Field monitor quickstart for Claude Managed Agents on a schedule. It names the deployment `Weekly field digest`, points `agent` at `./agent.md`, points `environment_id` at `./environment.yaml`, and leaves `vault_ids` as an empty list. The opening lines are:

```yaml
name: Weekly field digest
agent: "./agent.md"
environment_id: "./environment.yaml"
vault_ids: []
```